**Q: Newbie here. Which knob makes Claude Fable 5.2 think harder or lighter, and do I need to fill in `thinking`?**

The knob is the effort parameter. Claude Fable 5.2 supports five effort levels, `low`, `medium`, `high`, `xhigh`, and `max`, and the API default is `high`.

You don't need `thinking` to turn reasoning on, because adaptive thinking is always on for this model. In a Messages API request, either leave the parameter out or send the adaptive type:

```json
"thinking": {"type": "adaptive"}
```

Avoid `{"type": "disabled"}` and `{"type": "enabled"}` with `budget_tokens`. Claude Fable 5.2 answers both with a 400 error.